Nadia builds a help desk for a bicycle retailer. Her search already finds and sorts the right manual passages, but customers see raw excerpts instead of an answer.

The missing piece is the generation step of retrieval augmented generation (RAG). The Claude Cookbook guide "Retrieval augmented generation" (published July 2, 2024) shows it in Python at Level 3, where Claude re-ranks search results. The function `answer_query_advanced` calls `retrieve_advanced` for the re-ranked documents and context, places query and context in one prompt, sends it to Claude and returns the text through the guide's `get_text` helper. With the prompt's instructions omitted:

```python
def answer_query_advanced(query: str, db: SummaryIndexedVectorDB):
    documents, context = retrieve_advanced(query, db)
    prompt = f"""
<query>
{query}
</query>
<documents>
{context}
</documents>
"""
    response = client.messages.create(
        model="claude-haiku-5-5",
        max_tokens=2500,
        messages=[{"role": "user", "content": prompt}],
    )
    return get_text(response)
```

Nadia can load her manuals into the guide's `SummaryIndexedVectorDB` class and follow the same order: retrieve, build the prompt, call, return.